How does a token end up at `/var/run/secrets/anthropic.com/token` in a Kubernetes pod that federates with the Claude API? The directory comes from a read-only volume mount, and the file name comes from `path: token`:

```yaml
volumes:
  - name: anthropic-token
    projected:
      sources:
        - serviceAccountToken:
            audience: https://api.anthropic.com
            expirationSeconds: 600
            path: token
```

```yaml
volumeMounts:
  - name: anthropic-token
    mountPath: /var/run/secrets/anthropic.com
    readOnly: true
```

The pod spec also sets `serviceAccountName`, for example `inference-worker`. For Workload Identity Federation (WIF), the container receives the full file path in the environment variable `ANTHROPIC_IDENTITY_TOKEN_FILE`.